**Sixty-four slow callbacks at once**

Suppose every Claude API response triggers a callback that waits on a database query. In the Anthropic Java SDK, callbacks chained before a call finishes run on the client's completion executor, which by default tops out at 64 threads. With all of them busy, new work falls to the submitting thread. The caller's own thread may then block, and so may one of the HTTP client's threads. The fix for blocking callbacks is a custom executor, passed with the `completionExecutor` builder method in the latest Java SDK version.